**Q: A stoppage in my claude-for-manufacturing dataset ends before it starts. It still counts as an event even though its minutes get dropped, yes?**

Yes. Under the plugin's consolidated dataset contract, a row whose `integrity_flags` holds `end_before_start` or `duration_mismatch` has its minutes held out of every minutes total and out of the minutes ranking. It still counts as an event, and the exclusion is stated with the row.

Other flags have their own effects. With `future_timestamp`, the originating system's `as_of` timestamp is untrusted, so no age or "data as of" is stated from it. With `ncr_part_differs` or `ncr_dated_before_wo`, the part label or date on the NCR (nonconformance report) is not used for same-part history or to date a defect, and both values are shown.